Search your Messages API code for places where tool results are followed by a system message. If any of those messages pass along a decision or a handoff note, the code needs a change before it runs on Claude Opus 5.6, no matter which model it targeted previously. The change Anthropic's migration checklist asks for is to add an introductory line.